Month-end reconciliation falls to Hannah, the finance manager at an architecture firm that pays for a Claude Team plan. She has heard that several architects now log in to a rendering service with their Claude accounts, and she wonders whether that service could draw on the firm's Claude subscription or put charges on it.

It can't. Under signing in to other apps with Claude, which is in beta, an app that a user signs in to can't use or bill the organization's Claude plan, and this holds on both Team and Enterprise plans. The sign-in gives the app an ID, when and how the user last logged in to Claude, and the name and email address if it asks. Hannah has no plan charges from the rendering service to look for.